**Q: Since the workload identity pool is ours, Claude Tag can only touch things inside our Google Cloud organization, correct?**

Not by default. Claude Tag's Google Cloud identity can reach a resource in any project that grants it access, and that includes projects outside your Google Cloud organization.

To narrow this, create a Principal Access Boundary policy listing your organization, folders, or projects, and bind it to the principal set holding the identity Claude acts as. Once it's bound, Google Cloud blocks covered permissions on resources that none of the identity's policies include, no matter what roles those resources grant. "Covered" means the permissions Google lists for the policy's enforcement version. The policy is optional, so skip it if Claude should reach other organizations.